Teams that know which algorithms Workload Identity Federation allows already know the list for Claude Platform OAuth (beta) client assertions, because the two are the same. An identity provider can sign the assertion JWT with `RS256`, `RS384`, `RS512`, `ES256`, `ES384`, `ES512`, `PS256`, `PS384` or `PS512`. Anything else causes `auth.claude.com` to reject the assertion, and that includes `none`, `HS256`, `HS384` and `HS512`.